On a Claude Enterprise plan, a conversation can be missing from a user's chat history and from Claude's memory and still be covered at the organization level. Incognito chats, the temporary conversations started with the ghost icon, are such a case. They fall within the Compliance API, an interface available for Enterprise plans.